**My team finished coding the AI security server. What's left on the admin side before Inference hooks enforce anything?**

Configuration has four parts for a Claude Enterprise organization:

1. Allow Inference hooks for the organization.
2. Set up and test the AI security server, the HTTPS service that returns allow or deny verdicts.
3. Choose what to check and how failures are handled.
4. Enforce verdicts.

For the third part, **Check prompts and tool calls** is on by default. `tool_call` events also need **Validate tool calls** on, and `file` events, which belong to the beta file checks, need **Check files** on.

The person configuring it needs the `organization:manage` permission in claude.ai, which only the Owner and Primary owner roles hold.